A mail-sorting agent for a tennis club should highlight a run of messages by clicking the first and extending the selection to the last. The developer's workaround presses a key in one step and clicks in another, and the timing rarely lines up.

In the computer use toolset (`computer_toolset_20260801`) on the Claude API, used with Claude Opus 5.5, the click call carries the modifier itself:

```json
{"type": "tool_use", "id": "toolu_...", "name": "left_click", "toolset_name": "computer", "input": {"coordinate": [500, 300], "text": "shift"}}
```

`left_click`, `right_click`, `middle_click`, `double_click`, and `triple_click` share this input. `coordinate: [x, y]` is optional; without it, the click happens where the cursor already is. The optional `text` accepts `shift`, `ctrl`, `alt`, `super` (the Command or Windows key), or a `+`-joined combination like `ctrl+shift`. Unlike `hold_key`, these modifiers stay down only during that click or scroll.